A team already running a command-line worker for its self-hosted sandbox may decide to add a tool of its own, such as an order lookup. In Claude Managed Agents (beta), that calls for a different prebuilt worker, because custom tool implementations cannot be registered with the `ant` CLI worker. The team needs the SDK worker, and therefore one of the Python, TypeScript or Go SDKs, since no other SDK includes it. Its name is `EnvironmentWorker`.